**Getting a hosted MCP server listed for Claude users**

A developer who runs an internet-hosted MCP server, one that supplies tools and data to Claude, and wants it to appear in Claude's Connectors Directory starts at claude.ai/directory/manage. That address is the developer portal, and a paid Claude plan is needed to submit there. Once inside, the developer selects **Submit new** to begin a submission. The type to choose for a remote server is **MCP connector**.